During reporting season, a retail sector analyst wakes up worried that one of his companies published results while he slept. The first step of the morning-note skill covers that concern. The skill is in the earnings-reviewer plugin of Anthropic's anthropics/financial-services repository, and its Step 1, Overnight Developments, tells Claude to scan the coverage universe, meaning the stocks the analyst follows, in three categories: Earnings & Guidance, News & Events, and Market Context. His worry falls under Earnings & Guidance, which has three checks. Claude looks for coverage companies reporting overnight or pre-market. It looks for earnings surprises, a beat or a miss on revenue, EPS (earnings per share) and key metrics. It also looks at guidance changes, noting whether a company raised, lowered or maintained its outlook.